If an agent never leaves the web browser, operating a full desktop through computer use is a looser match than the task allows. Work limited to webpages, such as completing forms, reading content or switching among tabs, has a dedicated entry in the Claude API `tools` array:

```json
{
  "tools": [{ "type": "browser_toolset_20260801" }]
}
```

No `name` goes on this entry, and its `configs` field disables particular member tools. It declares the browser use tool.